**Anything to check before adding policies to custom tools in an existing deployment?** Our Claude Managed Agents worker was written a while ago and executes every `agent.custom_tool_use` event it receives.

Fix two things first. Your application executes custom tools, so a worker that ignores the permission outcome can run calls that were denied or are still waiting for approval. Have it read `evaluated_permission` on each call: run on `allow`, skip on `deny`, and on `ask` run only after you approve.

Then update to the latest SDK version, because older tool runners and environment workers can run denied calls too. Those in Python SDK 2.16.0, TypeScript SDK 1.16.0, Go SDK 2.17.0 and later handle this logic, though your application still sends the confirmation for `ask` calls. Managed Agents is in beta.